**The Elastic plugin for Claude: an overview**

The Claude plugin marketplace on claude.com lists a plugin named Elastic. Its listing describes it as a plugin for Claude that supplies skills, MCP servers and a telemetry mod for building with the Elastic stack.

Two MCP servers come with the plugin, and each one connects to a different host. The server called "Elastic" connects to mcp.elastic.co. The server called "Elastic Docs" connects to www.elastic.co.

The skills are named units, each with a description of the task it handles. The listing shows six of them, and their names fall into two groups. Two begin with `cloud-`:

- `cloud-onboarding`
- `cloud-provisioning`

Four begin with `elasticsearch-`:

- `elasticsearch-anomaly-detection`
- `elasticsearch-anomaly-detection-explainer`
- `elasticsearch-cluster-health`
- `elasticsearch-esql`

The last of these shows what a skill description looks like in practice. ES|QL stands for Elasticsearch Query Language, and `elasticsearch-esql` both writes ES|QL queries and runs them. According to the listing, its work has three parts. It discovers the schema, it chooses commands that the cluster's version supports, and it executes the queries through the elastic CLI, a command-line tool. The version of the cluster therefore decides which commands the skill selects.